Expecting a weak year, the head of portfolio operations at a buyout firm needs to know which companies could break the terms of their loans if earnings drop. Claude can examine this when it is connected to the firm's Databricks workspace, where it can query tables in plain English and run the firm's custom Unity Catalog functions. Claude Academy's Databricks tutorial gives this example prompt:

```
If we see a 15-25% EBITDA decline across the portfolio, which companies risk covenant breaches? What actions should we take?
```

The wording sets a range for the decline, names the scope as the whole portfolio, and asks for actions as well as a list. Claude might respond with a breach risk analysis organized by company and by scenario.